# Back-office questions about the Claude Small Business plugin

The plugin requires a Pro, Max, Ultra, Team or Enterprise plan and can be added in Claude on the web or the desktop app. The names below are skills, meaning instruction sets that Claude follows for a task.

**Which skill shows when cash will be short?**
That is `cash-flow-snapshot`. From cash, invoices, bills and incoming settlements it makes a forecast at 30, 60 and 90 days and marks the tight weeks. It reads tools such as Xero, Intuit QuickBooks, PayPal, Stripe, Ramp and Gusto.

**Does every late payer get the same reminder?**
No. After ranking overdue invoices, `invoice-chase` drafts each reminder to match that customer's past payment behavior. Gmail, Microsoft 365, Airwallex, Stripe, Xero and Intuit QuickBooks are among its tools.

**Who submits payroll?**
You do. The `payroll-prep` skill reviews timesheets, points out what looks wrong and readies the run. It uses Gusto, Intuit QuickBooks, MYOB, NetSuite, Notion, Xero and Zoho Books.

**What can I hand my accountant?**
Two skills write for the accountant. With `month-end-prep` you get books reconciled against your payment processors, discrepancies flagged and a close packet. With `tax-season-organizer` you get quarterly estimated taxes or a year-end 1099 list.

**Can it warn me about low stock?**
Yes. `inventory-planner` follows each item's sales pace, alerts you before you run out and drafts reorders. Its tools are Shopify, Square, NetSuite, Intuit QuickBooks and Google Calendar.

**What if I use different software?**
The tools named are defaults, and customizing the plugin lets you point a skill at the ones you use.